**Our nightly cleanup archives old sessions. I expected the agent to post a wrap-up for any workflow it had going, but nothing shows up.**

No wrap-up is coming. In Claude Managed Agents (beta), archiving a session ends its workflow runs (executions of programs the agent wrote), both running ones and idle, paused ones. The agent normally gets a turn to read how a run ended, but after an archive or a termination that turn doesn't happen.

Each affected run gets `workflow_run.status_ended` with this `result`:

```json
{"type": "stopped"}
```

A run that the agent stops gets the identical value, and nothing in the event distinguishes the two cases. Avoid coding as if archive and agent stop were the only possible causes of `stopped`.